# How to list your MCP App on Claude's Artifacts page

Follow these steps when your remote connector's MCP App already renders in Claude and you want people to open it from the **Artifacts** page without asking. You do this by marking a tool as a global entry point. It works for Verified directory connectors and custom connectors, in organizations with access, for users who have the unified chat and Cowork experience.

## 1. Edit the tool's `_meta` on your server

Add the `openai/ui` key, give it an object whose `entrypoints` list holds a `global` entry, and leave `ui.resourceUri` in place. In your `tools/list` result, the tool's `_meta` then reads:

```json
"_meta": {
  "ui": { "resourceUri": "ui://example/home" },
  "openai/ui": { "entrypoints": [{ "type": "global" }] }
}
```

With the MCP Apps SDK, pass this same `_meta` object to `registerAppTool()`.

## 2. Refresh the tools list

A new or edited entry point can take up to about two hours to show up in Claude, and reloading the page doesn't avoid the wait. To skip it:

1. Go to claude.ai/customize/connectors/yours and select your connector.
2. Open the three-dot menu.
3. Click **Refresh tools list**.

The refresh covers your own account only. A colleague testing alongside you can still be waiting for the change.

## 3. Look for the app

Open the **Artifacts** page (claude.ai/artifacts) in Claude on the web. Check two places, because a listed app appears either as a tile of its own or in the page's **New** menu.